**How soon to retry after granting access**

Seconds after finishing the setup steps in her cloud, a developer at a recipe-planning app asked Anthropic to check the connection and got a refusal. She was about to tear everything down and start over.

Waiting is the better first move. She is linking a cloud account in the Verification Portal, where an organization connects an AWS account, Google Cloud project, or Azure subscription to Anthropic. When the portal shows "Couldn't verify access" during linking, she should pause for a minute and then click **Try again**, since her cloud can need that long to apply the setup.

If the second attempt also fails, the portal lists likely causes beneath the message, and she should go through them one by one. Clicking **Back to instructions** brings the setup up again so that she can compare it with what she ran.